Autocomplete offers `.model(...)` and `.maxTokens(...)` to the developer of a flat-pack furniture assembly helper, but nothing that tells Claude how hard to work on a tricky step. She wonders whether the Java library lacks the option.

The option exists and is called effort, but the Claude API Java SDK places it one level down. `MessageCreateParams.Builder` has no `.effort()` method. Effort belongs to `OutputConfig`, so the code builds an `OutputConfig` first and hands it to `.outputConfig(...)`:

```java
import com.anthropic.models.messages.MessageCreateParams;
import com.anthropic.models.messages.OutputConfig;

OutputConfig output = OutputConfig.builder()
    .effort(OutputConfig.Effort.HIGH)
    .build();

MessageCreateParams params = MessageCreateParams.builder()
    .model("claude-opus-5-6")
    .maxTokens(16000L)
    .outputConfig(output)
    .addUserMessage("The drawer rails don't line up. Which step went wrong?")
    .build();
```

Other levels are `LOW`, `MEDIUM`, `XHIGH` and `MAX`. Claude Opus 5.6, used here, defaults to `medium` when effort is unset.